**Q: My call to `claude-opus-5-6` succeeded in Java. Now where is the answer? I just want the words on the console.**

The answer sits inside `response.content()`. In the Anthropic Java SDK, a `Message` carries its output as content blocks, so you pick out the text blocks and read the string from each one:

```java
Message response = client.messages().create(params);
response.content().stream()
    .flatMap(block -> block.text().stream())
    .forEach(textBlock -> System.out.println(textBlock.text()));
```

Two different `text()` methods appear here, and they do different jobs. The one inside `flatMap` is called on a content block and turns the stream of blocks into a stream of text blocks. The one inside `forEach`, `textBlock.text()`, is called on a text block and yields the wording that gets printed.